A stale list of privacy law developments can still show where to look, even when it can't be trusted for what the law currently is. A skill in Anthropic's privacy-legal plugin is therefore told to begin with the last-verified date and, if more than 90 days have passed, to state that date, how many months ago it was, and that the list is serving as a checklist of areas to search rather than as an authority on current status. The instruction appears in the plugin's Privacy Currency Watch file, `references/currency-watch.md`, in the claude-for-legal repository.